Site reliability engineer Grace wants a Claude Code cloud session to download Kubernetes and HashiCorp tools, build a Conda environment and contact her monitoring service. She needs to know which of these hosts are open by default.

When the cloud environment runs on **Limited** network access with **Allow package managers** checked, as a new environment does, the default allowlist includes dl.k8s.io for Kubernetes, releases.hashicorp.com for HashiCorp and repo.anaconda.com for Anaconda and Conda. Apache, Eclipse and Node.js (nodejs.org) hosts are there as well. For monitoring, it allows Datadog through `*.datadoghq.com` and `*.datadoghq.eu`, and Honeycomb through api.honeycomb.io. Content delivery hosts include sourceforge.net, packagecloud.io and fonts.googleapis.com.

Grace can check her download and monitoring hostnames against those entries. Where the unified HIPAA configuration is applied, its network rules are the ones to check.